A student on a Pro plan watches his usage closely and does not want Claude Code preparing summaries he might never need. He uses both the terminal and the VS Code extension's chat panel.

He should turn off precompute compaction, the background summarizing that counts toward usage. In a settings file:

```json
{
  "precomputeCompactionEnabled": false
}
```

In a terminal session he can also run `/config` and switch off the **Precompute compaction** row, if that row appears. With the value `false`, Claude Code writes the summary when the conversation compacts rather than ahead of time.

There is a side effect for his VS Code work. Setting the key to `false` also turns off idle compaction, the summarizing of a long conversation you stepped away from, in the VS Code extension's chat panel and in the desktop app.